**Q: Checking my understanding of OAuth for a Zoom App: with PKCE, the verifier stays on my server and only the challenge goes out to the frontend. Correct?**

Correct. PKCE (Proof Key for Code Exchange) uses a pair of values, a code verifier and a code challenge derived from it. The Zoom Apps security guide in the partner-built Zoom plugin (`anthropics/knowledge-work-plugins`) stores the `code_verifier` in the server-side session and says that it never leaves your server. The challenge is the part that travels: you send it to the frontend or include it in the OAuth redirect URL. According to the guide, all Zoom Apps OAuth flows should use PKCE, because it prevents authorization code interception attacks.